To find out which agent version a Claude Managed Agents session on Amazon Bedrock (beta) was created from, or which model, system prompt, MCP servers, skills and tools it has, read the session object itself. Each session keeps a copy of its agent with `id`, `name`, `description`, `model`, `system`, `mcp_servers`, `skills`, `tools`, `multiagent` and `version`. That copy sits in the session's `agent` field, so the originating version is at `agent.version`.